**Our EFS bucket reports `draining`. No workspace uses it anymore, so I assume I can tear it down?**

Not yet: keep both the bucket and Anthropic's access to it. With Enterprise Frontier Safeguards (EFS, in beta), the Admin API's External Storage record (Anthropic's record of your bucket) has a `status.type` that matches a label under **Storage destinations** in the Claude Console:

| `status.type` | Console | Meaning |
| --- | --- | --- |
| `pending_configuration` | Needs setup | Registered, not yet activated |
| `available` | Ready | Activated, no workspace uses it |
| `active` | Active | At least one workspace is set to use it |
| `draining` | Draining | No workspace uses it now, but at least one did before |

Unlike `available`, `draining` tells you the bucket was in use earlier.